Nine thousand scanned recipe cards, already transcribed to text, sit in a folder at a cookbook publisher. For every card, an editor wants Claude to standardize the measurements, check the ingredient list against the steps, and rewrite the instructions, which takes several model calls per card. The developer's first design is a program that loops over the cards and calls the Messages API for each step.

That design is valid, and Claude Platform has a second way to build it. Claude Managed Agents is an alternative to the Messages API for a large job that repeats the same step across many items.

Two trade-offs apply. The recipe files have to reach the agent, so they must be uploaded, or a GitHub repository holding them must be mounted. Managed Agents is also in beta. It is not available on every platform, so the publisher checks its own platform before choosing.